While reading his MCP server's log in Claude Code, Paolo finds this text beside one of his tools: `input schema would be rejected by the Anthropic API`. Oddly, the tool is still offered to Claude, although he expected tools with broken schemas to be dropped.

Claude Code normally excludes a tool whose input schema breaks the API's property-name rule or the JSON Schema draft 2020-12 rule. The exception is when feature flag fetching is on but the flags haven't arrived. In that state Claude gets the tool unchanged, and the server's log records the line Paolo saw.

Version matters as well. Before Claude Code v2.1.328, such tools also weren't excluded when feature flag fetching was off. The line means the schema breaks a rule, so Paolo should fix it on the server.